Ingrid manages vendor contracts for a manufacturing company that uses Claude for Work. A director asks her whether Anthropic could keep some stripped-down version of the company's data past the usual periods, for its own studies. She has searched the standard retention figures and found no yes or no.

The answer depends on her company's contract with Anthropic. If that contract permits it, Anthropic may anonymize the organization's data for research or statistical purposes, and it may then retain that information for longer. Permission in the contract is the condition, so Ingrid's step is to read the agreement and see whether it allows such anonymization. This holds for Anthropic's commercial products, such as Claude for Work and the Anthropic API. Anthropic's Trust Center and Data Processing Addendum give more information about its privacy practices.